Five results came back from a librarian's search script, but she knows the museum's files mention the donor many more times. She needs the rest and sees no page number to increase.

The Glean endpoint `POST /rest/api/v1/search`, as documented for the enterprise-search skill in Anthropic's anthropics/claude-tag-plugins repository, pages with a `cursor`. This is an opaque token, meaning the caller does not interpret it. The request for page 1 omits it. The response includes a `cursor`, which the next request passes back verbatim:

```json
{
  "query": "donor correspondence",
  "pageSize": 5,
  "cursor": "...",
  "requestOptions": {"facetBucketSize": 10}
}
```

Here `"..."` stands for the exact string from the previous response. Two signals tell her script when to stop. The boolean `hasMoreResults` says whether another page exists, and `cursor` is absent on the last page. A short page is not such a signal, since servers may return fewer results than `pageSize` asks for.